# Design note: choosing an input schema for `tool()` in the Python Agent SDK

**Context.** `tool()` is the Python Agent SDK's decorator for defining MCP tools with type safety. Applied to an async function, it produces an `SdkMcpTool`. Its arguments are `name`, a unique identifier; `description`, a human-readable account of what the tool does; `input_schema`, a type or dict that defines the input parameters; and the optional `annotations`, a `ToolAnnotations` value that gives clients behavioral hints. This note concerns `input_schema`, which comes in three forms.

**Default: a simple type mapping.** This is the recommended form. Each parameter name maps to a Python type.

```python
{"text": str, "count": int, "enabled": bool}
```

**For complex validation: JSON Schema.** A rule such as a lower bound on a number is written as a JSON Schema dict. The one below sets a minimum of 0 for `count` and lists only `text` as required.

```python
{
    "type": "object",
    "properties": {
        "text": {"type": "string"},
        "count": {"type": "integer", "minimum": 0},
    },
    "required": ["text"],
}
```

**For a typed schema: a TypedDict class.** The class itself is passed as `input_schema`.

**Field descriptions.** Wanting a description on a field is not a reason to leave the simple mapping. That form and the TypedDict form both read a description from `Annotated[type, "description"]`:

```python
{"latitude": Annotated[float, "Latitude coordinate"]}
```

Despite the similar names, `Annotated` and `annotations` do separate jobs. `Annotated` comes from `typing` and describes one field of the schema, while the `annotations` argument carries hints about the tool's behavior.